Web fetch, once included in a Claude Messages API request, is used at Claude's discretion, and the test is whether the request points at a specific page or document. A URL in the conversation or in a previous tool result meets that test: "Summarize this article: `<url>`" leads a supported model such as `claude-opus-5-6` to fetch. General-knowledge and open-ended questions that refer to no particular page do not meet it, so "What are best practices for REST API design?" gets a direct answer without retrieval.